A volunteer building a video room for a neighborhood book club needs to know which calls start things up, get a member into the room and get them out again. In the Zoom Video SDK for Web, these are the session lifecycle methods of `VideoClient`, the singleton client object. The API reference in the partner-built Zoom plugin for Claude lists their signatures:

```
init(language, dependentAssets, options?)
join(topic, token, userName, password?, timeout?)
leave(end?)
on(event, callback)
off(event, callback)
```

`init` initializes the SDK, `join` enters a session and `leave` leaves or ends it; each of those three returns an `ExecutedResult`. The password and timeout for `join` are optional, as is the `end` argument of `leave`. To react to what happens in the session, the volunteer subscribes to events with `on` and unsubscribes with `off`, both of which return `void`.